**Reviewer's reply: why an Agent Skill submission was returned (Claude Platform example)**

*This fictional reply concerns an Agent Skill, a directory with a `SKILL.md` file that instructs Claude on a workflow.*

Thanks for submitting `formatting-sales-reports`. I can't approve it for production yet. A Skill can leave an agent worse off if it triggers incorrectly, conflicts with other Skills, or gives poor instructions, so we require evaluation before anything ships. Four items need attention.

**The suite covers only successes.** You sent two queries, and the Skill is meant to activate on both. We ask for 3–5 representative queries spanning three kinds of case: the Skill should trigger, the Skill should not trigger, and ambiguous edge cases. Please add a request that has nothing to do with report formatting and one where the intent is unclear.

**Only one model was tested.** Your results come from Sonnet. Our organization also runs Haiku and Opus, and how effective a Skill is varies by model. Run the suite on all three.

**There is no coexistence run.** You tested the Skill in isolation, meaning alone. We also need results with it loaded alongside the Skills already active. Both runs should verify triggering accuracy and output quality, and we need to see no regressions across the active set.

**The security sign-off carries your name.** Authors should not review their own Skills. I will assign someone else to carry out the security review using the review checklist. Before resubmitting, check the draft against Skill authoring best practices; approval follows once that review and the evaluation suite are both in hand.